**Two ways to download a Code Artifact in the Compliance API, compared**

Anthropic's Compliance API has two endpoints for retrieving the content of a Code Artifact. They deliver data in the same manner and differ in which content they address.

| | Download Code Artifact Content | Download Code Artifact Version Content |
|---|---|---|
| Method | GET | GET |
| Path | `/v1/compliance/apps/code/artifacts/{artifact_id}/content` | `/v1/compliance/apps/code/artifacts/{artifact_id}/versions/{version_id}` |
| What is returned | The Artifact's current content | The content of one version of the Artifact |
| Delivery | Streamed as the response body, in chunks | Streamed as the response body, in chunks |
| `Content-Length` | Not sent | Not sent |

**What they share.** In both cases the response body is the content itself, streamed chunk by chunk. Neither response includes `Content-Length`, so a client cannot read the total size from that header.

**Where they differ.** The `/content` path needs only the Artifact's identifier, because it serves the current content. The `/versions/{version_id}` path needs a second identifier to pick out a single version.

**Versions with several files.** Download Code Artifact Version Content can be called with `multi_file_format=zip`. A version that has more than one file then comes back as a ZIP archive of its files. Two kinds of Artifact are excluded from this: a Claude Doc, whose `artifact_type` is `claude_docs`, and a Claude Sheet, whose `artifact_type` is `claude_sheets`. The ZIP result therefore depends on three conditions together: the option is set, the version has more than one file, and the Artifact is of neither of those types.